The delete operation for Claude Tag domain entries takes one allow or block rule out of a Bundle and leaves the decision about its hosts to three things. These are the domain entries that remain, the credentials, and the environment, meaning the sandbox that Claude works in. Together they can grant more access than Claude had while the entry existed, since the environment might allow requests that the entry stopped. The Claude Tag API is in beta and only Claude Enterprise organizations can use it.